A month-end close in Anthropic's small-business plugin needs a profit and loss report (P&L) and a register from the ledger that holds the books. For one supported ledger, which the plugin calls common among businesses at the larger end of the small-business segment, both come from reports and SuiteQL. That ledger is NetSuite, which the `month-end-prep` skill accepts as a ledger of record and maps in `reference/v2_sources.md`.